**`{"type": "internal"}` for `safeguards_storage`: effect and timing**

`{"type": "internal"}`, sent through the Admin API as a workspace's `inference_data_privacy.safeguards_storage`, removes that workspace from Enterprise Frontier Safeguards (EFS, in beta). The switch away from the customer-owned Amazon S3 bucket is delayed, just as attaching a bucket is. When it has taken effect, the workspace's new Sealed Safety Data is sent to Anthropic-managed storage. The exception is a workspace that returns to Legacy Zero Data Retention (ZDR).